On his first day in an immigration clinic, a student is asked to confirm a meeting with one client and to ask another for paperwork. He knows the clinic uses the legal-clinic plugin from Anthropic's anthropics/claude-for-legal repository, but he doesn't know what to type. The plugin's `client-letter` skill, which handles routine client letters from templates, takes one of three arguments naming the kind of letter: `appointment`, `doc-request` or `update`. For the meeting confirmation he runs:

```
/legal-clinic:client-letter appointment
```

For the paperwork he runs:

```
/legal-clinic:client-letter doc-request
```

The third argument, `update`, covers a brief status note such as "we filed it". The argument matters because the skill tells Claude to match the letter type to its template.